An `approval_required` response to the Admin API's External Storage attach request points to Anthropic's approval to turn off Anthropic Human Review in Enterprise Frontier Safeguards (beta). External Storage is the customer-owned bucket being attached to a workspace. Don't confuse this with `grant_required` or `authorization_check_unavailable`, which concern Anthropic's approval of customer-owned storage for your organization or for chosen workspaces.